CPT/HCPCS code validation, the check of procedure codes in the Prior Authorization Review Skill of anthropics/healthcare, can use a custom MCP connector if one is available. Otherwise Claude uses WebFetch on three allowed resources. The primary one is the CMS Physician Fee Schedule at https://www.cms.gov/medicare/physician-fee-schedule/search. The secondary one is CMS NCCI Edits at https://www.cms.gov/medicare/coding-billing/national-correct-coding-initiative-ncci-edits. The reference resource is the NUCC Provider Taxonomy at https://taxonomy.nucc.org/. WebSearch and WebFetch are restricted to these listed official CMS/NUCC sites.